Three server setups turn risk detection off in self-hosted Claude Managed Agents: using your own authorization service, serving several tenants, and rejecting calls with no workspace. Check for these when risk detection is missing from the console on your server. For the last two, the tenant setup and the workspace requirement, you can confirm the cause by searching the startup log for `risk_detection.serve stays off`.